**How oncall-kit's example marks tested connections**

A binding between a capability and a connection is shown together with evidence of what it could do when tried. Listing dashboards, running a test log query and reading CODEOWNERS plus recent PRs are examples of such checks, called probes. A ✅ signals success, while ⚠️ signals that a probe partly failed, and the partial failure is then written up under the Gaps heading. These marks fill the Probe result column of `STACK.md` in the fictional run1-webshop example of anthropics/oncall-kit.